Bito Wingman is Bito's coding agent, built to execute complicated commands. Its integrations with Jira and Confluence let it pull in scoped tasks and understand them, after which it writes or refactors code and then compiles, reviews and tests that code. According to Anthropic's case study on Bito, the advanced reasoning behind Wingman was provided by Claude 3.7 Sonnet.